**A laptop running out of disk**

Sofia freelances on a small laptop and likes to have Claude Code work on several tickets at once, each in its own copy of the project. She has been filling each copy with its own dependency and cache folders, and her drive is nearly full.

Claude Code's `worktree.symlinkDirectories` setting avoids the duplication. It symlinks directories from the main repository into the git worktrees created by the `--worktree` flag, the `EnterWorktree` tool, isolated subagents, and background sessions.

```json
{
  "worktree": {
    "symlinkDirectories": ["node_modules", ".cache"]
  }
}
```

The value is an array of strings, each a directory path relative to the repository root. Nothing is linked unless she asks: the key is unset by default, and Claude Code then symlinks no directories. She can add it to her user, project, or local `settings.json`, and organizations can set it in managed settings.